**Q: My vault already has a GitHub credential, so I figured the mounted repo's token lives there too. Isn't all GitHub auth in Claude Managed Agents kept in the vault?**

There are two places. The vault, a credential store attached to a session through `VaultIDs`, holds the credential for the GitHub MCP server. The mounted repository is a session resource, and it carries its own `AuthorizationToken`. In Go, both appear in the same `anthropic.BetaSessionNewParams` passed to the beta call `client.Beta.Sessions.New`:

```go
VaultIDs: []string{vault.ID}, // GitHub MCP credential
Resources: []anthropic.BetaSessionNewParamsResourceUnion{
    {
        OfGitHubRepository: &anthropic.BetaManagedAgentsGitHubRepositoryResourceParams{
            URL:                "https://github.com/org/repo",
            MountPath:          anthropic.String("/workspace/repo"),
            AuthorizationToken: "ghp_your_github_token", // repository token
        },
    },
},
```

Each is updated separately: the repository token through `client.Beta.Sessions.Resources.Update`, and the vault credential through `client.Beta.Vaults.Credentials.Update`.